# Interface Guidelines: Displaying a Workflow Run Card

These guidelines cover a card that shows one workflow run from Claude Managed Agents (beta). A workflow is a program that an agent writes to run many agents, and it can split its work into named stages called phases.

**Create the card** when `workflow_run.created` arrives, and treat the run as open from then on.

```json
{
  "type": "workflow_run.created",
  "workflow_run_id": "wrun_01J8XkN5uT3vHpLqRfWdY2",
  "name": "Find change-of-control clauses",
  "description": "Reads each contract and lists those that have the clause.",
  "phases": [
    { "id": "wrph_01Kd3b7c9", "name": "Reconcile the findings", "description": null }
  ]
}
```

**Title and subtitle.** Use `name` and `description`. The model wrote this text, for the run and for each phase, so wording from the user's request can reappear in it. A run's `name` is sometimes one that the server assigned. Hide the subtitle when `description` is `null`.

**Empty state.** `phases` is never missing, but it can be an empty list. The card needs a layout for that.

**Row labels.** `workflow_run.phase_started` and `workflow_run.phase_ended` identify a phase by `workflow_run_phase_id` alone, so keep the list from the created event to find names. Pair an end with its start using `phase_started_id`.

**Row wording.** Write "ended" and avoid a success mark. The end event fires when the workflow leaves a phase or when the run's end closes it, and it doesn't report whether the work was finished.

**Irregular sequences.** Phases run singly, in listed order, once at most, without an API guarantee. Allow two active rows at a time, add a fallback row for an unlisted phase, and show "not started" for a listed phase that a completed run skipped. No started row stays active after `workflow_run.status_ended`, because each started phase ends before it.